# Worked Example: A Designer Drafts a Builder Brief

Priya, a product designer, is doing the builder brief exercise in Claude Academy's "AI Fluency for builders" course. A builder brief is a reusable context document that she will give AI at the start of her projects.

**Self-reflection comes first.** She writes her four answers before opening any AI tool:

1. *What she is building:* a booking app for yoga studios, used by studio owners, which solves double-booked classes.
2. *Her role:* designer, personally responsible for shipping the scheduling flow.
3. *Her AI use so far:* she drafts interface copy with it, and she has avoided it for feature priorities because she wants those to come from her own customer interviews.
4. *The sentence to complete:* "If AI could handle first-pass mockup variations, I could spend more time on talking to studio owners, which is where the most important decisions get made."

**Drafting comes second.** She opens Claude, although any AI assistant would serve, and sends this message:

```text
I'm a builder, and I want to create a reusable context document
for future AI collaboration. My self-reflection answers are below.
Please draft a brief that I can paste into future sessions.

[four answers]
```

**Review comes third.** Going through the draft with Claude, she sees that her answers never mentioned her constraints. She adds the three-person team, the stack and the launch timeline. She then requests a format that is easy to copy and reuse.

**Reflection closes the lesson.** It asks what the completed sentence revealed about where her energy goes versus where it should go. Priya finds that mockups take up most of her week while customer conversations get little of it.